**Q: I put `"effort": "max"` in the model override when creating a Managed Agents session, and nothing seems different. Surely a session override beats the agent's setting?**

For effort, it doesn't. In Claude Managed Agents (beta), an effort level placed inside a per-session model override is not applied. Effort, which sets how hard Claude works on each inference call, belongs on the agent itself, inside its `model` object. In the Anthropic Python SDK (`anthropic>=0.118.0`), that is the `model` argument of `client.beta.agents.create`:

```python
model={"id": "claude-sonnet-5-5", "effort": "high"}
```

The create response echoes the resolved model configuration, so you can confirm the level there. Before choosing `max`, note that not every model accepts every level, and an invalid combination is rejected at create time.